Last week a product engineer at a language-tutoring app edited her agent's instructions and suspects the answers got worse. Launch is near, and she also needs the agent to act with each customer's own credentials. Two Claude Managed Agents tutorials cover these problems separately.

For the suspected decline, CMA_prompt_versioning_and_rollback teaches agent versioning, regression detection, version pinning and rollback. For the launch, CMA_operate_in_production teaches MCP toolsets, vaults for per-end-user credentials, webhooks and resource lifecycle. The example bank of the launch-your-agent skill maps them to its own interview in the same way: iteration and eval regression point to prompt_versioning_and_rollback, while the question about credentials points to operate_in_production. Both are Python notebooks in the managed_agents/ folder of anthropics/claude-cookbooks.